A site reliability engineer wraps every outbound call in an automatic retry. One night her provisioning script's request to set up a new package of Claude tools times out, and the wrapper is about to send it again immediately.

An immediate resend is risky with the Claude Tag API, which is in beta and available to organizations on a Claude Enterprise plan. Bundle names aren't unique: two Claude Tag bundles can share the same `display_name`, so a repeated `POST /v1/organizations/claude_tag/bundles` could leave her with a duplicate. When a create-bundle request times out or returns a `5xx` error, the right sequence is to wait a minute, list the organization's bundles to see whether the new one is there, and only then send the request again if it's missing. She should build that check into the retry path.